A translation agency's nightly PHP script prints the IDs of its Claude message batches, but the report is always short: it stops after the first handful, although many more batches exist. The script loops over `getItems()`.

In the Anthropic PHP SDK, a list response offers two ways to iterate. `getItems()` covers only the items on the page already returned. `pagingEachItem()` sends further network requests and yields items from all pages, beginning with the current page and continuing through the later ones.

```php
$page = $client->beta->messages->batches->list(limit: 20);

// current page only
foreach ($page->getItems() as $item) {
    echo $item->id, PHP_EOL;
}

// current page and every page after it
foreach ($page->pagingEachItem() as $item) {
    echo $item->id, PHP_EOL;
}
```

The full report needs the second loop. The first suits a screen that displays just the one page fetched by this beta list call.